A clinical operations lead has just sent off a request to estimate a study's odds and is about to leave for lunch. A permission prompt appears asking about a directory, and she wonders what to approve and whether she can walk away.

The README of the Clinical Trial Forecast skill, in Anthropic's anthropics/life-sciences repository, gives three pieces of advice for this moment. When Claude Science asks for the run folder, the directory holding the run's uploads and outputs, choose Read & write. Stay nearby for the first few minutes. Refuse any other folder or website that was not expected.

The reason for refusing is that a files-only run, one whose request sets "Data access allowed: files only", needs neither. She grants Read & write on the run folder and waits a few minutes before leaving.